**Brand new to this. I have a plugin folder called `my-first-plugin`. How should I lay out the folders for a Claude Code marketplace around it?**

Make a marketplace directory with two folders inside: `.claude-plugin/`, which will hold the `marketplace.json` catalog file, and `plugins/`, which holds the plugin itself. Then copy your plugin in. Run these in your shell, from the directory where `my-marketplace/` should be created:

```bash
mkdir -p my-marketplace/.claude-plugin my-marketplace/plugins
cp -r my-first-plugin my-marketplace/plugins/
```

Your plugin now sits at `my-marketplace/plugins/my-first-plugin`. If yours goes by another name, put its directory in place of `my-first-plugin` in the `cp` command, and use its own `name` when you list it in the catalog later.